"Delete old bucket in 30 days" is the calendar reminder an engineer at a car-rental support service set after moving the Claude assistant's stored prompt copies to a new Cloud Storage bucket. The 30 days were a guess.

The real date can be looked up. For Enterprise Frontier Safeguards (EFS) on Google Cloud's Agent Platform, in beta, she retrieves the project's data controls through the data controls API, which is also in beta and is called on the Claude API. An old bucket is listed in `retired_buckets` and an old Cloud KMS key in `retired_keys`, each with an `expires_at` time. The resource must be kept working, with its granted access, until that time.

If the bucket isn't listed yet, it still has to stay: it moves to `retired_buckets` only after EFS stops using it for new data.